Files in an Agent Skill are used by Claude in three ways: loaded when the Skill triggers, loaded as needed, or run without being loaded into context. In an example PDF Skill, the run-only case is the utility script `analyze_form.py`, stored in `scripts/` beside the form-filling script `fill_form.py` and the validation script `validate.py`. The as-needed case covers `examples.md`, `reference.md` and `FORMS.md`. The file loaded on trigger is `SKILL.md`, which carries the main instructions at the top of the `pdf/` Skill directory.